A PHP back office for a chain of climbing gyms glues query strings together by hand to fetch Claude costs for conversations that staff labeled with one code. The developer is moving to the SDK and wonders where those bracketed pieces go.

For the usage and cost analytics API (beta header `analytics-usage-cost-2026-08-24`), a filter on chat and session tags belongs in the `tags` parameter. Each key and its values nest under `claude_apps`:

```json
{"claude_apps": {"cost_code": ["CC-4410"]}}
```

In PHP and Java, the nested field is named `claudeApps`. C# and Go call the parameter `Tags` and the field `ClaudeApps`. The `ant` CLI takes the filter through `--tags`.

The SDK and the CLI encode keys and values, so the hand-written URL encoding can go. The filter still ends up in the URL as `tags[claude_apps][cost_code][]=CC-4410`, where request logs can capture it.